# Practice problem set: four turns, four next moves

Each case involves `claude-fable-5-1` on the Claude API with Resumable Messages enabled. The feature is in beta (header `resumption-2026-10-08`) and lets a paused turn continue from a token. Decide what to do next, then read the answer.

**Case A.** A turn paused inside a Message Batch. A user is now waiting, and you want to finish it on `/v1/messages`.
*Answer:* Resume it in a new batch. Crossing between a batch and `/v1/messages`, in either direction, might fail with `resumption_token_unusable`.

**Case B.** A turn on `/v1/messages` sets `speed` and pauses. You would like to finish it overnight in a batch.
*Answer:* It has to stay on `/v1/messages`. A turn with `speed` or `fallbacks` set (`Speed` and `Fallbacks` in C# and Go) can't move to a batch.

**Case C.** Two requests were refused, one on `/v1/messages` and one in a batch. The first returned an `available_on_other_model` token.
*Answer:* That token goes to `/v1/messages`, because a batch won't accept it. The batch refusal has no resumption token at all and is retried as a refused batch request. More generally, a batch request with `resumption` enabled can stop early and return no token.

**Case D.** A request used `tool_choice` to force a tool call. The turn completed the call and paused. Your parser expects a second call after resuming.
*Answer:* Fix the parser. The scope of `tool_choice` is the turn, so `claude-fable-5-1`, having paused, is under no requirement to call a tool again when it continues.